**My dashboard counts a control as covered whenever the Compliance API security posture endpoint returns an attestation object. A colleague says that overcounts. Is she right?**

She is. `GET /v1/compliance/organizations/{organization_id}/security_posture` still returns an attestation after it stops being in effect, so read its `state`. Only `in_force` means in effect. The other three values mean not in effect:

- `check_passing`: the automatic check passes.
- `review_due`: the attestation's end date, also called its review date, has come.
- `setting_changed`: the automatic check fails, either on a different value from the one whose risk was accepted, or after the accepted risk was recorded as ended.

Although the field's type allows null, the API does not send it. More values can be added, and an unknown one should be read as not in effect.